**Decision Guide: Onboarding, Sharing or Selling in the Folder Plugin**

The Folder plugin in the Claude Marketplace bundles a connector to `mcp.folder.dev` with six skills, which are components that each cover one type of request: folder-artifacts, folder-files, folder-onboarding, folder-selling, folder-sharing and folder-websites. This guide separates three of them by the question a person brings.

**Is this the person's first use of Folder through the plugin, or a question about what Folder can reach?** The match is folder-onboarding. Its topics are the folders that the connection reaches, reading or changing, connecting again, guest folders, the apps, and undo. Someone who needs to reconnect or who asks about guest folders is raising one of these topics.

**Does the person want a link to a file or a folder?** That request belongs to folder-sharing. The link options it covers include anyone with the link, a password, anyone, and an end date. A request to stop an existing link goes to the same skill, as does a question about where company sharing and invites are set.

**Does the person want to sell something or give it away?** The skill for both is folder-selling, and it applies to files as well as folders. It deals with connecting Stripe, with what can be sold and at what prices, and with free downloads and emails. Previews, changes, and how a product did are also part of it.

Sharing and selling both apply to files and folders, so the wording of the request helps tell them apart. Asking for a link points to folder-sharing, while asking to sell or give away points to folder-selling.